**My manager wants proof in writing that `claude-fable-5` won't vanish next quarter. What do I link?**

Send the Claude Platform "Model deprecations" page: https://platform.claude.com/docs/en/about-claude/model-deprecations. It lists the lifecycle status and retirement commitment of every Claude model, so a single link tells your manager both whether a model is still supported and what Anthropic has committed to regarding its retirement.

For Claude Fable 5, released June 9, 2026, the status is Active (legacy), with retirement not sooner than June 9, 2027. That date is the earliest possible retirement, not a scheduled shutdown. The model remains available, although Anthropic suggests considering a migration to Claude Fable 5.2, the current Fable model.